**Briefing: what each field of the Pyvar Arch Compute listing tells a reader**

The Claude marketplace entry for the Pyvar Arch Compute plugin carries several kinds of information, and each answers a different question.

The developer tier speaks to who made the plugin. Pyvar Arch Compute is marked Verified, the label for plugins whose developers have had their identity verified by Anthropic.

Classification is handled by the categories field. This plugin has two categories, Engineering and Code.

Technical scope comes from the summary under the title, which presents the plugin as architecture material on NumPy/Numba JIT, SciPy, Dask, Ray and task dispatch with Celery+Redis.

The "What's included" area shows the contents. One entry is listed there, pyvar-arch-compute, and it is labelled as a skill. Its description identifies it as architecture notes aimed at contributors to pyvar, the codebase at github.com/fibtecltd/pyvar. The subject of those notes is how pyvar's compute workers are put together, and the description pairs three libraries with three roles: Numba with the Monte Carlo kernel, SciPy with GARCH fitting, and Celery with task dispatch.

A reader who wants to know whether Anthropic has confirmed the developer's identity looks at the tier, while a reader who wants to know what the notes discuss looks at the summary and the pyvar-arch-compute description.